`DELETE /v1/organizations/claude_code/managed_settings/rbac_groups/{rbac_group_id}` is the Delete RBAC Group Claude Code Managed Settings endpoint. It belongs to the Claude Code Managed Settings API and deletes the Claude Code managed settings of the one RBAC Group whose ID appears in the path. That API is in beta, and only Claude Enterprise organizations can use it.

```
DELETE /v1/organizations/claude_code/managed_settings/rbac_groups/{rbac_group_id}
```